While tightening permissions, a cloud engineer named Wei trimmed the IAM policy on the ECS task role that Claude apps gateway uses to call Amazon Bedrock. He kept the foundation-model ARNs and removed the rest. Afterwards, Bedrock requests from developers' Claude Code sessions returned `403 AccessDeniedException`.

The task role's policy has to cover two families of ARNs: inference-profile ARNs and foundation-model ARNs. Leaving out either family produces the 403. Wei should grant these two actions on both families:

```
bedrock:InvokeModel
bedrock:InvokeModelWithResponseStream
```

The same error has other causes that are unrelated to IAM: the account hasn't submitted Anthropic's one-time use case form, or the automatic AWS Marketplace subscription triggered by its first invoke hasn't finished. Since Wei's gateway worked before his edit, the policy is the place to look.